**Re-ran modernize-brief, nothing in the analysis folder changed. Does it just overwrite the brief?**

Not without a question first. The code-modernization plugin's modernize-brief command compares the age of an existing `MODERNIZATION_BRIEF.md` with its inputs in `analysis/$system/`, such as `ASSESSMENT.md` and `topology.json`. When an input is newer than the brief, regenerating is considered justified. When the brief is newer than every input and you ran the command again anyway, which is your case, the command tells Claude to ask you what changed. The timestamps of the inputs are noted in the brief's header.